Two teams at a retailer use Claude Managed Agents (beta header `managed-agents-2026-04-01`). The support team wants its agent to read only the company's help site. The pricing team wants its agent to roam the web while avoiding one coupon site full of stale numbers.

Both goals map to a domain list on the `web_search` or `web_fetch` entry in the agent toolset's `configs`. An entry takes one of two lists. With `allowed_domains`, the tool can reach only the named hosts, which suits the support agent. With `blocked_domains`, the tool can never reach the named hosts, which suits the pricing agent.

Spelling depends on the SDK language:

| Language | Allow list | Block list |
| --- | --- | --- |
| Python | `allowed_domains` | `blocked_domains` |
| Java, PHP | `allowedDomains` | `blockedDomains` |
| C#, Go | `AllowedDomains` | `BlockedDomains` |

In C# and Go, the array itself is written `Configs`.